**From group membership to permissions with single sign-on**

Group membership in your OIDC identity provider determines what a token holder may do on a self-hosted Claude Managed Agents server. Three outcomes are possible. With one matching group, the caller gets that group's role: `admin`, `developer`, or `user`. With several matches, the highest role prevails. With no match, the server refuses the request with `403` and logs `token holds no role`. The group-to-role mapping behind these outcomes is the `roles` list in the provider's issuer entry in the settings file.